**No transparency log yet after enabling Access Transparency**

An organization with no recorded Access Transparency event has no transparency log (beta), so all of the log's endpoints answer `404`. This is normal until the first event brings the log into existence. It stops being normal when the Activity Feed has shown such an event for more than a few days and the endpoints still answer `404`: escalate then, even if the event has no `transparency_log_leaf_index`. During the waiting period, Anthropic's `axt-verify` tool ends with exit status `3`, meaning it could not complete.